Long data-migration sessions keep ending early on a retailer's self-hosted Claude Managed Agents server, because their threads outgrow what the server will load. The developer's first idea is to type a much larger number into `limits.max_event_read_bytes`, the setting that caps how many bytes of one thread's events are read into memory.

That shortcut is risky: increasing the setting alone can make the server run out of memory. The way to support longer sessions is to give the container a higher memory limit. With the setting at its default of `0`, the read limit follows the container's memory limit.

| Container memory limit | Read limit |
| --- | --- |
| 6 GiB | 1 GiB |
| 10 GiB | 2 GiB |

The `event read limit` line in the startup log confirms the result.